Someone holding a Code-with-Claude Makers Cardputer kit needs to get its M5Stack Cardputer-Adv set up before building anything on it. Anthropic offers a Claude Code plugin for that onboarding job. The plugin lives in the `claude-plugins-official` marketplace among the plugins Anthropic itself develops and maintains, and it is named cwc-makers, matching the kit's page at claude.com/cwc-makers.